A logistics analyst named Priya runs a script once every hour that sends the same long shipping policy to Claude on Amazon Bedrock along with a fresh question. She added a marker so the policy would be reused between runs, yet her hourly requests never became faster or cheaper.

The schedule is the cause. Prompt caching, which saves Claude's processing work on repeated content so later requests can reuse it, keeps that work for only 5 minutes, according to the Claude with Amazon Bedrock course. By the time her next hourly run begins, the cached work is long gone.

Prompt caching is therefore most useful when identical content is sent repeatedly within a short timeframe. If Priya collects her questions and sends them back to back, with the unchanged policy ahead of the cache point `{"cachePoint": {"type": "default"}}`, the follow-up requests can read what the first one wrote.